**What to do with a value or field the code has never seen**

One day a session object from the Compliance API may arrive with a product label outside an integration's known list, or with an extra field. A Claude Enterprise integration that forwards the unfamiliar label unchanged and skips the unexpected field carries on as new product surfaces ship. Code written this way is called a forward-compatible handler, and the label it passes through is `product_surface`.